`aws-external-anthropic:Delete*` has no hold on workspace archiving when it is denied in an IAM policy for Claude Platform on AWS. Workspaces there can be archived but never hard deleted, and the action for archiving, `ArchiveWorkspace`, stays available under such a denial. Shutting off all write routes below `/v1/organizations/workspaces` takes a denial of three named actions: `CreateWorkspace`, `UpdateWorkspace`, and `ArchiveWorkspace`.